After returning one supplier price list, a food-truck commissary's purchasing helper marks the job done, and users get an empty reply because Claude asked for a second list. The helper uses programmatic tool calling on the Claude API, in which Claude's script calls the app's tools from a code execution container (version `code_execution_20260120` or later).

A single turn can pause more than once. When the client's result arrives, the code continues from the point where it stopped. The next response either pauses again with more programmatic `tool_use` blocks or completes the code execution so Claude can carry on with the turn. The helper therefore needs a loop: while `stop_reason` is `"tool_use"` and a block's `caller` names a code execution version, send a `tool_result` for every pending call. Each pending call times out after about 4 minutes, raising `TimeoutError` inside the code.